**Q: If we start using Meridian Connector for Xero, does it get write access to every client's ledger at once?**

No. According to its listing in the Claude plugin marketplace, a firm connects the clients that it authorizes and then chooses the level of ledger access for each one, either read-only or read-write. Because the choice is made per client, one client can be set to read-only while another is set to read-write. The firm then works from the AI tool that its team uses, with Claude and Cowork named as the places to delegate work to Meridian Starter. Afterwards, the team reviews the results and any items that need its judgment.